Each request from a real-estate listing writer on the Claude API carries a long home-inspection report that no other request will ever contain. The developer sees a low `cache_read_input_tokens` count next to a high `input_tokens` count and blocks out a day to find what is breaking the prompt cache.

There may be nothing to find. A cache-breaker is a change between requests that spoils a prefix the API could have reused. When input is mostly unique per-request payload, like these reports, that content can never be cached.

A second harmless explanation applies if the listings go through batch processing: misses that arise from concurrent batch requests are artifacts of that concurrency. Neither situation is a breaker, and neither has a fix. The hunt for a breaker makes sense only after ruling out both explanations.